`<session-context nonce="...">` is an XML-style tag found inside `text` blocks of Compliance API transcripts (Claude Enterprise only) for Claude Tag and the new projects experience. It wraps instructions and context that Anthropic added for the session, for example a project's instructions and memory. Usually it opens the first `user` message, and sometimes it is that entire message. The `nonce` attribute is repeated on the closing tag. A companion tag, `<system-note>`, encloses a note for Claude, such as how to handle the message or what changed in the session.